**My PHP controller calls `$client->beta->agents->create` and then opens a session, on every incoming request. I copied that from a sample and it runs fine. Is it OK to ship?**

Move the create call before you ship. For Claude Managed Agents in production, `agents->create` belongs in setup and should stay out of the request path, meaning the code that runs each time a request arrives. Agents persist, so your handler only needs the stored agent ID to pass to `$client->beta->sessions->create`.

Samples for the Anthropic PHP SDK show creation in code because some teams have to provision agents programmatically. If that is your situation, keep using `$client->beta->agents->create`, but run it during setup and record the ID it returns for the request handler to read.